`/claude-api hillclimb` also serves model migrations, where a Claude-powered app moves to a newer Claude model and its prompts are tuned for that model. The loop still runs a fixed eval, reads failures, changes the app and measures again. The added requirement falls on the proposals: each change needs to account for the new model's breaking changes and for its behavioral shifts.